Fatima's cosmetics assistant needs a customer's saved shades and the brand's stock notes in the same conversation. Claude Managed Agents (public beta; the API may change before general availability) handles this in a single session. She lists one `memory_store` entry per memory store, a persistent set of files the agent can open, and may list up to eight. In the Anthropic Python SDK:

```python
session = client.beta.sessions.create(
    agent={"type": "agent", "id": agent.id, "version": agent.version},
    environment_id=environment.id,
    resources=[
        {"type": "memory_store", "memory_store_id": store.id,
         "access": "read_write",
         "instructions": "This customer's personal preferences."},
        {"type": "memory_store", "memory_store_id": catalog.id,
         "access": "read_only",
         "instructions": "Brand-wide product guidance. Consult before recommending items."},
    ],
)
```

The objects `agent` and `environment` already exist, `store` is the customer's memory store, and `catalog` is the shared one. Each entry sets its own access level, so the agent can update the customer's file while only reading the brand's notes.